**Beating the baseline almost every time**

Near-total wins create a measurement problem in a pairwise eval of a Claude app. When a variant saturates near 100% against the saved baseline outputs, the win rate can no longer separate better changes from worse ones. Swapping out the baseline is the wrong response, since the original has to stay. Instead, save the saturating variant's outputs as fixed files too and keep reporting a win rate against each set. The newly frozen set is the second reference.